**Choosing an MCP feature by goal**

Picking a Model Context Protocol (MCP) feature starts with what the server should accomplish. Asking the user a question in the middle of a tool call is the job of elicitation. Handing users a one-click workflow calls for a prompt. A dynamic family of things like `db://{table}` fits a resource template, while browsable files, docs and schemas fit a plain resource. On-demand fetching by Claude, with parameters, belongs to a tool. This mapping is the quick decision table in the `build-mcp-server` skill's reference on resources and prompts, in anthropics/claude-plugins-official.